# How to Reference Shared Code and MCP Servers from a Plugin Agent File

These steps follow `agents/orchestration/deployment-orchestrator.md`, an example agent for complex multi-environment deployments. It belongs to `enterprise-devops`, the advanced sample plugin in the plugin-structure skill of Anthropic's plugin-dev plugin (claude-plugins-official repository).

**1. List the MCP servers and their jobs.** Under a heading called MCP Integration, the agent's Markdown body names three servers. `kubernetes` deploys and manages containers, `terraform` provisions infrastructure, and `github-actions` triggers deployment pipelines.

**2. Build paths to shared code from `${CLAUDE_PLUGIN_ROOT}`.** This variable gives Claude Code plugins portable path references. The sample keeps its shared modules in the plugin's `lib/` directory, and the agent loads the Datadog module that way for monitoring:

```javascript
const { DatadogClient } = require('${CLAUDE_PLUGIN_ROOT}/lib/integrations/datadog')
const metrics = await DatadogClient.getMetrics(service, timeRange)
```

`getMetrics` receives two arguments, the service and a time range, and the call is awaited.

**3. Use the same pattern for notifications.** The agent file says that updates go out via Slack and PagerDuty, and it includes code for Slack:

```javascript
const { SlackClient } = require('${CLAUDE_PLUGIN_ROOT}/lib/integrations/slack')
await SlackClient.notify({
  channel: '#deployments',
  message: 'Deployment started',
  metadata: deploymentPlan
})
```

Here `notify` takes a single object with `channel`, `message` and `metadata`, and the deployment plan travels as the `metadata` value.

Both snippets start from the same prefix, `${CLAUDE_PLUGIN_ROOT}/lib/integrations/`, and differ in the module name at the end of the path and the client that they extract.